"Download everything" saves every project a user owns in standalone Claude Design. To reach it, click "Download" on the home page of the standalone version, which closes on December 14, 2026. The download includes files but leaves out chats and comments. Organizations with the HIPAA-ready configuration are the exception: their members download projects one at a time instead.